# Key inventory: what each API key in our secrets store can do in Terraform

An infrastructure team listed its three keys and checked each against the Anthropic Terraform provider on the Claude API.

| Key | Managed Agents resources | Organization resources |
| --- | --- | --- |
| Developer API key scoped to the staging workspace | Accepted | None |
| Admin API key | Not accepted | Workspaces, workspace members, external keys, OpenTelemetry destinations, organization user data sources |
| Service account key scoped to the organization | Only when the provider block sets `workspace_id` | Workspaces, if the service account has the admin organization role |

**Finding 1: no key covers identities.** Service accounts, workspace service accounts, federation issuers, federation rules and federation rule workspaces sit behind endpoints that need an `org:admin` token, which comes from a federation rule with that scope or a login with `--scope org:admin`. All three keys are unusable there. A few changes, such as managing a federation rule that itself grants `org:admin`, go through the Claude Console whatever token is used.

**Finding 2: acceptance is not the whole story.** The Admin API key is accepted for members, external keys and destinations, but changes to those three should be made with an `org:admin` token. The same advice applies to the organization-scoped service account key, and to personal keys scoped to the organization.

**Finding 3: telemetry is the exposed spot.** Suppose an apply replaces the credentials of an `anthropic_telemetry_destination` and the API refuses the organization-scoped key. The destination carries on with its old credentials, and exports stop when the observability platform revokes them.

**Action.** The block managing organization resources moves to an `org:admin` credential.